The team behind an internal code review bot has created an agent and a session in Claude Managed Agents, and now needs to tell the agent what to look at. The instruction travels as a `user.message` event, POSTed to `/v1/sessions/$SESSION_ID/events` inside an `events` array. Its `content` field is an array of content blocks, so the text is wrapped in an object with `type` set to `text`. In cURL, with the beta header `managed-agents-2026-04-01`:

```bash
curl -X POST https://api.anthropic.com/v1/sessions/$SESSION_ID/events \
  -H "Content-Type: application/json" \
  -H "x-api-key: $ANTHROPIC_API_KEY" \
  -H "anthropic-version: 2026-10-21" \
  -H "anthropic-beta: managed-agents-2026-04-01" \
  -d '{
    "events": [
      {
        "type": "user.message",
        "content": [{ "type": "text", "text": "Review the auth module for security issues" }]
      }
    ]
  }'
```

`$SESSION_ID` holds the `id` returned when the session was created, such as `sesn_abc123`. The request has two levels of arrays: `events` on the outside and `content` within the message.